**Q: Zoom Scheduler API: base URL? And where's the OpenAPI spec?**

According to the Scheduler reference file in the partner-built Zoom plugin for Claude (`references/scheduler.md` in its rest-api skill, in anthropics/knowledge-work-plugins), the base URL is `https://api.zoom.us/v2`. The Scheduler paths listed in that file are appended to it, so the operation that lists schedules becomes:

```
GET https://api.zoom.us/v2/scheduler/schedules
```

The same file names the canonical OpenAPI JSON, the machine-readable description of the API, as https://developers.zoom.us/api-hub/scheduler/methods/endpoints.json. The plugin's endpoint inventory says it mirrors that Zoom API Hub document. For authentication details, the reference points to a separate file, `authentication.md`.